**Claude Code tap dictation timed out mid-prompt. Can I continue where it left off?**

You can, provided you haven't edited the dictated words. After a tap-mode recording in the Claude Code CLI stops by itself, its text stays in the prompt. Move the cursor to the end of that text and tap `Space`, which starts recording again and adds to what is there.

Tap once more when you finish. Claude Code then sends the whole prompt, the earlier words and the new ones together, if the resumed recording added at least three words.

Editing the words closes off this route. If the footer shows `dictation stopped: the prompt changed`, send or clear the prompt before you dictate again.